**Does the Contentful Remote MCP server need any setup on the Contentful side? I think something has to be installed first.**

That's right. The Contentful MCP listing in the Claude marketplace gives this requirement: the Contentful Remote MCP App must be installed in a Contentful environment before the Remote MCP server can be used within that environment. The condition is tied to the environment, so check that the app is present in the specific environment where you intend to use the server. Installing the app also gives space admins the dashboard that controls which Contentful tools AI clients can use.